**The config for my Claude API agent lists its memory store as enabled. Isn't that enough evidence the eval is testing it?**

A config entry doesn't show that the score depends on the store. Do two runs. Disable the memory store and confirm that the score drops. Then enable it and read the transcripts to confirm that it actually engages. The same pair of runs applies to any mechanism the score is meant to depend on, including a tool or an instruction file. Should the score barely move either way, the eval isn't measuring the lever you intend to pull. Check this before the first full pass and again before round 1 of tuning.